**Handover memo: taking an Inference hooks server from prototype to production**

You are inheriting our AI security server, the HTTPS service that Anthropic calls for an allow or deny verdict on each governed request. The feature is Inference hooks, which is limited to Claude Enterprise organizations. The prototype already speaks the wire protocol. A production server has four further design choices to settle:

1. Deduplicate deliveries on the `webhook-id` header.
2. Store every verdict with its `reference_id`, so that denials can be joined to our records.
3. Decide whether to run an always-allow server to archive transcripts. This one is optional.
4. Write `deny_reason` for the end user.

I suggest starting with the fourth, because people see it directly. When we deny a request, the person who sent it reads our `deny_reason` text, and anything past 500 characters is truncated. Today the prototype returns strings like `SCAN-4417`, which mean something only to our team. Replace them with a sentence that says what to change, such as: "This message includes what looks like an API key. Remove the key and send it again." Put the instruction first and keep it short.

The scanner code still has a home: save it in our own verdict record, next to the `reference_id` from the second item. Anthropic logs each denial in the Activity Feed as a compliance activity of type `inference_hooks_request_denied`, and that activity carries the `reference_id` we returned, so an engineer can go from the feed entry to the stored code.